**We've always trimmed old screenshots from computer use runs. Does that carry over to a model with preserved thinking?**

It shouldn't be your approach there. Pruning, meaning removing older screenshots from the conversation, invalidates later thinking on models with preserved thinking. For those models, shorten the history with on-demand compaction, a Claude API feature that is in beta.

Your existing logic remains the right method on other models, where pruning older screenshots is how you keep a long loop within the image count and request size limits. If one codebase serves both kinds of model, branch on whether the model has preserved thinking: compact when it does, prune when it doesn't.